Someone browsing IAM in an AWS account that hosts a customer-held Enterprise Frontier Safeguards (EFS) S3 bucket can tell each Anthropic role's job from the end of its name. Writing uses the suffix `-ingest`, reading `-read`, maintenance `-maintenance`, and erasing media `-media-erasure`, while "Test setup" and later checks use `-verify`. These are five of the seven roles in the CloudFormation stack. Each name begins with `anthropic-efs-` followed by 20 characters specific to that stack, supplied by the template parameter RoleDigest, giving names like `anthropic-efs-${RoleDigest}-read`.